**Delete versus archive for a Claude Managed Agents environment: same result under two names?** Our runbook uses the words interchangeably and I suspect that's wrong.

Your suspicion is right, because they are two operations with their own endpoints and outcomes. An environment is the reusable configuration template that a session's containers are built from. Sending `DELETE /v1/environments/{id}` deletes it, and the API answers with status 204. Sending `POST /v1/environments/{id}/archive` keeps the environment in place but switches it to read-only: sessions already using it carry on, and new sessions cannot reference it. Don't mistake archive for a reversible soft delete. No unarchive operation exists, so an archived environment stays archived permanently. The runbook should name the endpoint it means in each step.